**Triage cases: six reports about a Claude Enterprise MCP tunnel**

An on-call engineer has to sort reports between the compromise response, which shuts an MCP tunnel down and replaces it, and the procedure for a leaked token, which applies when no compromise case does.

| Report | Verdict |
|---|---|
| A shared note could have revealed both a connect token and a setup token. | Compromise response. |
| A backup of the `data/` directory or `mcp-tunnel` Secret could have been exposed. | Compromise response, because either can hold the private key of the certificate authority (CA) or server certificate. |
| An intruder is suspected in a cluster that has installs for three tunnels. | Compromise response for each of the three. A suspect host, Owner account or Owner session also qualifies as a trigger. |
| Each install's CA fingerprint was checked, and one CA on the tunnel remains unexplained. | Compromise response. An unexplained token is treated alike. |
| Revoking a leaked token failed a second time. | Compromise response. |
| One token leaked, and none of the cases above applies. | Leaked token procedure. |

Look at the tunnel's page before acting. If it shows a **Beta** badge or a **Beta token**, or lacks a **Connect tokens** section, carry out the response for a research preview tunnel first, unless those steps are what brought you to the compromise response.

An organization without access to MCP tunnels sees a **Tunnel token** instead of a banner or **Beta token**. What you can do with it selects the steps. A token whose value you can show follows the steps for "This is a beta tunnel," and a token that you can only rotate follows the steps for a **Beta token**.